**Reading the settings in effect for an organization**

To find out which settings are actually in effect for a given organization, a caller of the Claude Compliance API sends a GET request with that organization's ID in the path. The operation that does this is named "Get effective organization settings", and its route ends in `/settings` under the compliance organizations path:

```
GET /v1/compliance/organizations/{organization_id}/settings
```

Replace `{organization_id}` with the ID of the organization whose effective settings are wanted.